Tool execution errors in programmatic tool calling travel through the same `tool_result` block as successful results. When Claude's code in the code execution container calls your tool and the tool fails, put the error message in `content` and set `tool_use_id` to the `id` of the pending `tool_use` block. Claude's running code receives the error and can handle it. This Claude API feature requires code execution tool version `code_execution_20260120` or later.

```json
{
  "type": "tool_result",
  "tool_use_id": "toolu_abc123",
  "content": "Error: Query timeout - table lock exceeded 30 seconds"
}
```